**So I just brought my MCP tunnel up, sent a request from Claude, and got an HTTP 502. The odd part is that the mcp-proxy log doesn't even show `request started`. Did I break the proxy config?**

That symptom points away from the config. According to the mcp-tunnels plugin's `/create-docker-mcp-tunnel` command, a 502 with no `request started` entry in the mcp-proxy log means cloudflared, the agent that connects outbound to Anthropic's tunnel edge, had not finished registering, or a rolling update was under way.

Wait until cloudflared has logged four `Registered tunnel connection` lines, then retry the request. You can check with:

```bash
docker compose logs cloudflared | grep -i "Registered tunnel connection"
```

Containers take a few seconds to start, so rerun the check if the first result is empty.